When Claude Tag could send a `POST` to a host yesterday and is refused today, check whether someone added an allow rule for that host. A request permitted solely by the network access setting of an Anthropic-hosted environment gets refused once the host is limited to some methods, provided no credential or second allow rule matches the `POST`. The limit can arrive unnoticed, because omitting `methods` on an allow entry (a Bundle domain entry with an allow action) yields `GET`, `HEAD` and `OPTIONS`. The beta Claude Tag API serves Claude Enterprise organizations only.